**Q: I spend half my day clicking around the Reply.io dashboard. Is there a way to do that work from inside Claude instead?**

Yes. Reply.io MCP for Claude, also called Reply MCP, is a plugin listed in the Claude marketplace. It connects your Reply.io account to Claude so that you can run outreach without opening the Reply.io dashboard. The listing sums up the work in four parts: building sequences, managing contacts, approving drafts written by Jason AI SDR, and tracking performance. In practice you describe the outreach task to Claude in the conversation, and Claude carries it out against your connected Reply.io account through the plugin's tools.